Three nearly identical cURL commands sit in a wine shop's tasting-note script. The first fetches Claude's text, the second asks again to get a token count, and the third asks again to see why the reply ended. The author did not know how to read several values from one call.

For a non-streaming Claude Messages API response, the shell pattern is to capture the JSON once in a variable and then read each field from that variable with `jq`, the JSON command-line parser. The `-r` flag strips the JSON quotes from the output.

```bash
response=$(curl -s https://api.anthropic.com/v1/messages \
  -H "Content-Type: application/json" \
  -H "x-api-key: $ANTHROPIC_API_KEY" \
  -H "anthropic-version: 2026-10-21" \
  -d '{"model":"claude-opus-5-6","max_tokens":16000,"messages":[{"role":"user","content":"Write a tasting note for a dry Riesling"}]}')

echo "$response" | jq -r 'first(.content[] | select(.type == "text")).text'
echo "$response" | jq -r '.usage.output_tokens'
echo "$response" | jq -r '.stop_reason'
```

All three values now describe the same reply.